The bookkeeper for a decentralized organization has many wallets and wonders whether the month's mismatches are scattered or trace back to one wallet or one platform. The Roll Forward Reconciliation tab of the TRES Finance Ledger Reconciliation report works at the level of a wallet and asset pair. Its key column is "Historical Close - Expected Close", and a non-zero value means the roll-forward does not balance for that wallet and asset. According to the playbook of the `tres-report-analyzer` skill in the TRES Finance plugin for Claude Code, Claude should report how many balance IDs pass versus fail, the top 5 largest discrepancies, and whether those discrepancies cluster on specific wallets or platforms. The clustering item answers the bookkeeper's question directly.